**I use Claude Code in both the terminal and the desktop app. Is there one setting that blocks Remote Control for everything on this machine?**

Yes. Set `disableRemoteControl` to `true` in `~/.claude/settings.json`:

```json
{
  "disableRemoteControl": true
}
```

With that saved, no Claude Code session on the computer connects to Remote Control, the feature that makes sessions appear on your other devices. It covers CLI sessions as well as those in the Claude Desktop Code tab. Expect one exception: a session that was connected at the moment you saved the file can remain connected. For such a session, turn Remote Control off yourself. In Desktop, that means turning off the session's **Remote Control** switch.